The `uprof_` ID passed as `UserProfileId` is mandatory when an Enterprise Frontier Safeguards (EFS) S3 bucket serves one customer of a company that offers Claude to its own customers. The company has this user profile ID. With it set, the stack's roles accept only the calls Anthropic makes for that customer. The requirement is the same whether the customer or the company runs the CloudFormation deploy. Add it at the end of the command, and if the template copy already has a value written in, pass that same one:

```
--parameter-overrides OrganizationId=... BucketName=... RoleDigest=... UserProfileId=<user profile ID>
```